Inside a bike-share operator's Kubernetes cluster, traffic between namespaces is blocked unless someone writes a rule for it. A developer has one internal service for dock availability and another for repair tickets, both MCP servers that Claude should call, and he needs to know which pod gets the rule and on which port.

In the Claude Enterprise MCP tunnel stack, the component that talks to your MCP servers is `mcp-proxy`, the stack's proxy. It connects to them at runtime. No fixed port applies here: the ports and protocols are whatever you configured in your routes, so they may differ from the 443 TCP that `tunnel-client` and `setup` use toward Anthropic. He should read the port and protocol from the route for each of the two servers, then allow `mcp-proxy` to reach each server on exactly those values.